**Questions and answers on early 0.1.x releases of the Python Claude Agent SDK**

*Does Claude Code have to be installed before the SDK will work?*
Not since version 0.1.8, when the Python Claude Agent SDK package began shipping with Claude Code included by default. Developers who preferred a separately installed build could point to it with the `cli_path` field in the options.

*What is the path `~/.claude/local/claude` for?*
It is the location of a locally installed Claude CLI. Version 0.1.7 added support for using the CLI found there, so that developers could develop and test with custom Claude CLI builds.

*Can an agent return data in a fixed shape instead of free text?*
Yes. Structured outputs, supported from version 0.1.7, let an agent return validated JSON that matches a schema the developer supplies.

*An old tutorial sets `max_thinking_tokens`. Is that still the right option?*
It was the right option when version 0.1.6 introduced it. It controlled the maximum number of tokens allocated for Claude's internal reasoning process, which allowed tuning between response quality and token usage. Version 0.1.36 deprecated it. The `thinking` field added to `ClaudeAgentOptions` in that release takes precedence over `max_thinking_tokens`.

*Which release put `tool_use_result` on messages, and on which type?*
Version 0.1.22 added the `tool_use_result` field to `UserMessage`. Code that reads this field needs that version or a later one.